February 23, 2026 is the date on which the rule for bots in external Zoom meetings changes, according to the bot-authentication reference of the partner-built Zoom plugin in anthropics/knowledge-work-plugins. A Meeting SDK bot could join an external meeting without either user token before that day, since both were optional. From that day on, the bot must present one of them: a ZAK (Zoom Access Key) token or an OBF (On-Behalf-Of) token.